**The `user` message that confirms a text editor edit**

A `user` message is how an application reports a completed edit from the Claude API text editor tool (`str_replace_based_edit_tool`). Its content is a `tool_result` block:

```json
{
  "role": "user",
  "content": [
    {
      "type": "tool_result",
      "tool_use_id": "toolu_01PqRsTuVwXyZAbCdEfGh",
      "content": "Successfully replaced text at exactly one location."
    }
  ]
}
```

The value of `tool_use_id` repeats the `id` of the `tool_use` block in which Claude requested the edit, and `content` states the outcome in plain text.